A procurement analyst at a logistics firm has a brother who freelances on a personal paid plan and asks quick questions and hands off whole projects in a single conversation. She wonders when her company's account gets the same thing.

Her answer came on October 23, 2026, when Anthropic announced that the unified Claude experience was generally available for Claude Enterprise plans. The unified experience brings Claude chat and Claude Cowork together as one Claude. Pro and Max plans received it first, in September. An editor's note on the announcement explains that mentions of "Max" from before October 30, 2026 include what are now the Max and Ultra plans, so the September rollout covered those subscribers as well. Existing Claude Enterprise customers were told to expect an email about the rollout for their organization.